# How to re-enable a disabled Claude API key with curl

These steps use Enable API Key, an endpoint in the beta organization part of the Claude API, to bring a disabled key back into use.

**1. Put the key's ID in a variable.** The ID fills the endpoint's only path parameter, the string `api_key_id`.

```bash
API_KEY_ID=apikey_01BcDeFgHjKmNpQrStUvWxYz
```

**2. Send a POST with no body.**

```bash
curl https://api.anthropic.com/v1/organizations/api_keys/$API_KEY_ID/enable \
    -X POST \
    -H 'Content-Length: 0' \
    -H 'anthropic-version: 2026-10-21' \
    -H "Authorization: Bearer $ANTHROPIC_API_KEY"
```

Two variables play separate roles here. `$API_KEY_ID` names the key to be turned on, while `$ANTHROPIC_API_KEY` supplies the bearer credential for the request itself. The `Content-Length: 0` header matches the empty body. The `anthropic-version` header is an optional string on this endpoint, and the command above sets it to `2026-10-21`.

**3. Read the result.** A 200 response carries a `BetaAPIKey` object, which describes the key. The example response has these fields: `id`, `created_at`, `created_by`, `expires_at`, `key_type`, `name`, `partial_key_hint`, `principal`, `scope`, `status` and `type`. Look at `status` first, since it reads `"active"` once the key is on again. The `type` field reads `"api_key"`.

**4. Confirm that it was the intended key.** Compare `id` and `name` with what you expected. The field `partial_key_hint` helps too, as it shows the key in shortened form, for example `sk-ant-api03-R2D...igAA`.

The procedure works for disabled keys only. Archived and expired keys stay off, and a disabled Admin API key has to be handled in the Console.